An analyst's market research agent runs on Claude Sonnet 5. To save money, the team set it to `medium` effort, and its reports now rest on only one or two searches. They want the agent to dig through more material before it writes.

The effort parameter on the Claude API trades capability against speed and token spend, and it also influences how much the model uses tools. On Claude Sonnet 5, the `high` and `xhigh` levels show substantially more tool usage in agentic search and in coding. The team can therefore raise the research agent from `medium` to `high`, which is the default for Claude Sonnet 5, or go up to `xhigh`. At those levels they should leave headroom in `max_tokens`, so that the model has room for thinking and tool calls.